**Writing a setup runbook for new projects on Anthropic managed Claude in Google Cloud. What line do I add so message and model calls leave a record?**

Add this step: in the project's audit log settings, turn on Data Access logs for `claude.googleapis.com` and select every Data Access log type.

The step is needed because, on Claude Models on Google Cloud (Anthropic managed), Data Access logs are the Cloud Audit Logs type that covers messages, batches, files, skills, and models, plus Claude Managed Agents resources such as credential vaults. These logs are off by default.

Spell out "every type" in the runbook. Different routes are written under different Data Access log types, so a project with only some of them selected records some calls and misses others.